When Claude's script misreads what your tool returned, look first at the data and then at the documentation. The data must be a string that Claude can deserialize, such as this JSON text:

```json
"[{\"customer_id\": \"C2\", \"revenue\": 12000}]"
```

The documentation must tell Claude plainly what output format to expect, including the JSON structure and field types. In programmatic tool calling on the Claude API, where Claude calls tools from code in a code execution container, that format documentation belongs in the tool description.